**Q: Zoom RTMS media formats?**

Three are listed in the RTMS use case of the Zoom plugin, part of Anthropic's knowledge-work-plugins repository. RTMS stands for Realtime Media Streams, Zoom's WebSocket-based access to live meeting media. Audio arrives as PCM 16-bit, which the plugin pairs with transcription and analysis. Video arrives as H.264 and is paired with visual AI and recording. Transcripts arrive as JSON, with real-time captions as the use case. Each media type therefore has its own format, and an app that consumes all three handles PCM 16-bit, H.264 and JSON.